**Q: If I create a dream in the Claude API with just a model ID, I expect the response to echo back just that ID. Can my parser rely on that?**

No, the parser should expect an object. In the beta Dreams API, the response always gives the model as an object, typed `BetaDreamModelConfig`, even if the request gave only a model ID.

`BetaDreamModelConfig` describes the model that runs the dream, and it comes from the request that created the dream. The dream, an asynchronous job that uses past sessions to produce a reorganized version of a memory store, uses this model for all of its work.